Putting a session led by a live instructor inside a simulation environment, and mapping tokenized joins to training cohorts, is one documented way to combine Unity with the Zoom Video SDK. Among the five high-level Unity scenarios in the video-sdk skill of the partner-built Zoom plugin for Claude (GitHub repository anthropics/knowledge-work-plugins), this pattern is the one titled "Training simulators with live instructor".